**Can the proxy in a Claude Platform MCP tunnel forward to any host I put in its routes?**

Not by default. As protection against SSRF (server-side request forgery), the proxy in an MCP tunnel stack dials only upstream addresses in the RFC1918 private ranges:

- `10.0.0.0/8`
- `172.16.0.0/12`
- `192.168.0.0/16`

When the hostname of an upstream MCP server resolves outside those three ranges, the proxy logs `IP validation failed: <ip> is not a private address`. For a legitimate address, you can add the narrowest covering CIDR to `upstream.allowed_ips` in the proxy config. That setting replaces the three defaults, so list any private ranges your other upstream servers need as well. MCP tunnels on Claude Platform are in research preview.